An architecture-review tool asks Claude for exhaustive critiques of large system designs, with a beta setting switched on so that a single answer can stretch over several calls. One critique arrives incomplete, and the developer has to decide whether it can be picked up again.

That setting is Resumable Messages, a beta feature of the Claude Messages API under which one turn can span several requests. It comes with a beta value for `stop_reason`, the response field that explains why generation ended: `server_timeout`. The API returns it when it ends a request that has Resumable Messages enabled at or before that request's server timeout.

The tool should treat the critique as truncated and not present it as finished. Next it reads `stop_details.resumption` in the response. If that has the type `available`, the tool resumes the turn. Resuming is conditional on that type, so the check comes first.